**Q: I've built MCP tools before. Where does the build-mcp-server skill cover everything else, like resources, asking the user for input, or sampling?**

Three reference files in Anthropic's build-mcp-server skill handle that ground. `references/resources-and-prompts.md` covers resources and prompts, the two non-tool primitives. `references/elicitation.md` covers elicitation, the spec-native way for a server to get user input in the middle of a tool call, including the capability check and fallback. `references/server-capabilities.md` covers instructions, sampling, roots, logging, progress and cancellation. For mid-call questions, open the elicitation file; for sampling, where the server needs LLM inference in its tool logic, open the server-capabilities file.